**Where does `"summarized"` go in a Claude Messages request?**

*Q: A coworker told me to "turn on summarized" so that our streamed Claude API replies include a reasoning summary. I assumed it was a top-level argument next to `max_tokens`. Right?*

A: Not quite. `"summarized"` is the value of `display`, and `display` is a key inside the `thinking` field. With the Python SDK and Claude Opus 5.6, the streaming call looks like this:

```python
with client.messages.stream(
    model="claude-opus-5-6",
    max_tokens=16000,
    thinking={"type": "adaptive", "display": "summarized"},
    messages=[{"role": "user", "content": prompt}],
) as stream:
    for event in stream:
        print(event.type)
```

Here `client` is `anthropic.Anthropic()` and `prompt` is your question string. Setting `display` to `"summarized"` asks for a summary of Claude's thinking, which your code can print before the answer.